The last web service that a food-truck owner's nephew worked with took its secret at the end of the URL, so his first draft of a daily-menu caption script tacks the Claude key onto `https://api.anthropic.com/v1/messages` as a query string.

A cURL or raw HTTP request authenticates to the Claude API through a header instead. The API key is the value of `x-api-key`. He exports the key as an environment variable and lets the shell insert it, which leaves the URL bare:

```bash
export ANTHROPIC_API_KEY="your-api-key"

curl https://api.anthropic.com/v1/messages \
  -H "Content-Type: application/json" \
  -H "x-api-key: $ANTHROPIC_API_KEY" \
  -H "anthropic-version: 2026-10-21" \
  -d '{
    "model": "claude-opus-5-6",
    "max_tokens": 16000,
    "messages": [{"role": "user", "content": "Write a caption for birria tacos."}]
  }'
```

If his key is scoped to the whole organization, this request also requires `anthropic-workspace-id` with a `wrkspc_...` value, a header that Admin API requests refuse.